Description, one of the 4Ds in Claude Academy's AI Fluency for Students course, means steering the AI to act as a tutor or coach when the goal is learning. The role to steer it away from is the answer-giver. An instruction such as "Guide me with hints and questions, don't solve it for me" directs an assistant like Claude toward the tutoring role.